Browser Use, Browserbase, Daytona, and E2B are the partners that publish their own drivers for the beta browser and computer toolsets in Anthropic's Python and TypeScript SDKs. A driver is the component that operates the browser or desktop when Claude calls a tool. Browser Use ships a driver for the browser toolset, and Browserbase ships its Stagehand driver for that same toolset. Daytona's driver serves the computer toolset. E2B provides drivers for both.